**Q: Background conversation summaries with Claude: how often should I refresh them?**

The instant compaction pattern in the Claude Cookbook's "Session memory compaction" recipe (Anthropic Python SDK) separates the first summary from later refreshes. The summary is called session memory, and it is built in the background so it is ready before the context fills up.

The first session memory is generated once the conversation passes an initial soft token limit. After that, you have two options for triggering updates. You can update after every subsequent turn, or you can update periodically at natural breakpoints, for example every ~10k tokens or after 3+ tool calls. The recipe's demo class, `InstantCompactingChatSession`, uses a token-based trigger: by default it updates once 2000 new tokens have accumulated since the last update.